Greg administers agents for a ski-rental chain. With the season ending, he wants to shelve the agent's notes for the summer and bring them back into service in December.

Archiving is the wrong tool for a temporary pause. The notes are in a Claude API memory store (beta), a named container for agent memories, and archiving a memory store can't be undone. An archived store can't be attached to new sessions, so it couldn't serve December's sessions. Greg should leave any store that he'll need again unarchived.

To see where a store stands, he checks `archived_at` on the `BetaManagedAgentsMemoryStore` object. It is `null` if the store hasn't been archived. Otherwise it holds the time of archiving in RFC 3339 format, such as `2019-12-27T18:11:19.117Z`.